Yuki set `disableRemotePreviewScripts` to `true` to stop scripts in SSH and WSL HTML previews in Claude Desktop's Code tab. A few laptops still have a Desktop version older than v5.1231.0, and scripts keep running in their Browser pane previews.

She has two options for those machines: update Desktop, or add a second key.

```json
{
  "disableRemotePreviewScripts": true,
  "disableBrowserExternalNavigation": true
}
```

The second key carries a cost. On every computer that receives `disableBrowserExternalNavigation`, users can no longer browse external sites. Before setting it, Yuki should also check how it affects Cowork and chat.

The workaround doesn't extend to the file pane. There, both keys need Claude Desktop v7.37095.0 or later, so updating Desktop is the way to cover that pane.